**Q: Isn't "tech training program" enough of a description? Claude can fill in the rest of the toolkit, surely.**

A generic label like that tends to leave you with abstract concepts. For a tech workforce program, tell Claude what the model really is, for instance "20-week virtual instruction + paid corporate internships + industry certifications." Add three more kinds of detail to the prompt:

- The commitments your employer partners have made
- The wraparound services (support services for participants) that you provide
- Realistic outcome targets

With those specifics, the frameworks Claude builds in the program design toolkit are grounded in how the program will really be implemented.